**HIPAA enablement on Claude Enterprise is one-way**

HIPAA enablement for a Claude Enterprise organization is a one-way decision. Once HIPAA is on and the Business Associate Agreement (BAA) is accepted, the change can't be reversed from organization settings. It also resets certain settings across the organization, returning some configurations to their defaults. The onboarding modal and the Implementation Guide, which is downloadable during the flow, detail what changes. Both the BAA and the Implementation Guide must be reviewed before accepting.